The `name` field is one of two required fields in the YAML frontmatter of SKILL.md, the required file in every Agent Skill. It has a maximum length of 64 characters and may use lowercase letters, numbers, and hyphens only. It can't contain XML tags or the reserved words "Anthropic" or "Claude." Anthropic's own example follows these rules:

```
---
name: brand-style-guidelines
description: Anthropic's official brand colors and typography…
---
```